**Four mistaken assumptions about `limited` networking in Claude Managed Agents**

The `limited` policy on a Managed Agents environment blocks network access unless it is opted in through `allowed_hosts` (a list of hostnames) or the flags `allow_package_managers` and `allow_mcp_servers`. Each assumption below sounds reasonable and is wrong.

**"A domain entry covers its subdomains."** A bare hostname matches that one host. With `example.com` listed, `www.example.com` stays blocked. The wildcard has the opposite gap: `*.example.com` matches every subdomain but not `example.com`. Covering both takes two entries:

```json
{
  "networking": {
    "type": "limited",
    "allowed_hosts": ["example.com", "*.example.com"]
  }
}
```

**"Listing the package registry as a host is as good as the flag."** It is not. Using `packages` requires `allow_package_managers: true`, the flag that opens PyPI, npm and the like. A request with `packages` and no flag fails with a 400, whether or not the registry appears in `allowed_hosts`.

**"The web tools run outside the container, so the environment's policy can't affect them."** `web_search` and `web_fetch` do execute on Anthropic's servers, but under `limited` networking they still obey `allowed_hosts`. The link works in the other direction too: a host added to the list for the sake of these tools becomes reachable from the sandbox.

**"With both flags on, the web tools can reach at least something."** The flags grant nothing to the web tools. In the configuration below, no `web_fetch` call returns a page and no `web_search` call returns a result, because no hosts are listed:

```json
{
  "networking": {
    "type": "limited",
    "allow_package_managers": true,
    "allow_mcp_servers": true
  }
}
```